**`No available ports for OAuth redirect`**

This Claude Code error appears during an OAuth sign-in to a remote MCP server:

```text
No available ports for OAuth redirect
```

It means Claude Code couldn't bind a local port for the listener that receives the sign-in callback. Something on the machine is preventing it from listening on `127.0.0.1`, such as security software or a sandbox policy that denies local listeners. Check for such a block, allow Claude Code to bind a local port, and restart the sign-in, for example by selecting the server in `/mcp`.